Should the vineyard group's harvest-planning agent use an encryption key that the company controls? Its developer is weighing the option while adding safeguards on Claude Models on Google Cloud (Anthropic managed).

With Enterprise Frontier Safeguards (EFS, in beta), the company's own bucket is required but its own key is optional. A workspace without one uses an Anthropic-managed key. Choosing the company's key has a prerequisite: customer-managed keys must be turned on for the organization. An Organization Admin then attaches the key to the workspace in the Claude Console.

Attaching has a permanent side effect. It turns on Access Transparency for that workspace, which records Anthropic personnel access to the data it covers, and Access Transparency can't be turned off afterward. Turning on EFS for a workspace triggers it too. The cloud provider bills key operations.